**What an Anthropic outbound address proves**

Anthropic's outbound ranges, `160.79.104.0/21` and `153.61.208.0/20`, are the fixed addresses from which Anthropic contacts customer systems. Every Anthropic customer's traffic draws on the same ranges. When one of these addresses shows up as the source of a request, the only conclusion available is that the request passed through Anthropic. It says nothing about which customer was behind it, so these ranges should not serve as the sole access control on a system.